The pixel dimension limit for images sent to Claude depends on how many images a request carries, according to the Claude Academy course on Claude with Google Cloud's Vertex AI. With one image, its height and width may each be up to 8000px. With multiple images, the maximum height or width falls to 2000px.